Running a job twice and approving a call twice are both avoidable after a reconnect in Claude Managed Agents with async tools (beta, header `managed-agents-2026-04-01`). A call that your code already began is never restarted: deliver its result once available, or report an unknown outcome in an error result if the work is gone. Among the remaining calls, a custom tool call that you allowed earlier needs only to be run and answered, although it still shows `ask`. Telling started calls from unstarted ones depends on the client's own record of started calls.